**Our firewall template only lists IPv4 ranges. Good enough for a Claude browser sandbox?**

Extend it. For a container that runs the browser behind the beta browser toolset (Python or TypeScript SDK), the egress rules should block link-local and private address ranges in both IPv4 and IPv6. The link-local block includes the cloud metadata address `169.254.169.254`, so confirm that your template covers it.

Look at the DNS line too. Allow DNS only to the container's resolver.

These blocks matter even with a URL policy in place, because a link Claude clicks or a redirect can take the browser to those addresses. If the firewall is enforced outside the container, it also won't see loopback inside it.